**Timeline: one afternoon round on a support-bot eval**

This walkthrough follows an interactive `/claude-api hillclimb` session, in which an agent iteratively improves a Claude-powered app against a fixed eval. The eval has 40 cases with 3 repetitions (reps) each, and this round writes to `v3/`.

**14:02.** The agent edits the app's prompt and writes `v3/change.*` in the main session.

**14:04.** It starts the eval command as one `Bash` call with `run_in_background: true` and a `timeout` sized for the run. Eval runs can stretch from minutes to hours, and backgrounding means the developer is not stuck waiting.

**14:20.** The developer asks an unrelated question about the previous round's report and gets an answer, because the conversation is free.

**14:35.** "How's it going?" The eval scaffold prints a line of the form `k/N done ... ~Ns left` every 30 seconds and copies it to `v3/progress.txt`. The agent reads that file and replies in one line with the count and the estimated time remaining.

**14:58.** The completion notification arrives. The agent does not accept it yet. A finished round has N×R rows (cases times reps) in `results.jsonl`, so it counts the rows in `v3/results.jsonl`, expecting 120, and confirms that `v3/summary.json` exists. Both checks pass.

**15:00.** With the output verified, the agent regenerates `report.html` through the report builder, which comes in full and lite variants, and tells the developer the score and the path.

**15:03.** Choosing the next change comes last. If the check-in cadence agreed in the plan calls for a check-in now, the agent asks with `AskUserQuestion`; otherwise it states the change and proceeds.